**Multiple text blocks in a `search_result`'s `content` array**

The `content` array of a Claude API `search_result` block can hold several text blocks, and citations refer to whole blocks. Splitting long material into logical pieces therefore gives Claude finer citation boundaries, while a single large block means every citation returns the full text. In this example, a claim about rate limits can cite just the second block:

```json
{
  "type": "search_result",
  "source": "https://docs.company.com/api-guide",
  "title": "API Documentation",
  "content": [
    { "type": "text", "text": "Authentication: All API requests require an API key." },
    { "type": "text", "text": "Rate Limits: The API allows 1000 requests per hour per key." }
  ],
  "citations": { "enabled": true }
}
```